# Self-check quiz: requests, containers and delayed results

Each question concerns the code execution tool on the Claude API, which runs Claude's commands in a sandboxed container. Assume `claude-opus-5-6` unless another model is named.

**1. Two requests are sent one after the other with the same tool definition and nothing else linking them. Do they share a container?**

No. Every request starts in a new container by default. Sharing happens when the second request passes back the `id` found in the top-level `container` object of the first response.

**2. A request on `code_execution_20250825` reuses a container. Will a Python variable bound in the earlier request still exist?**

Persistence of interpreter state isn't part of that version. Variable bindings carry across requests under three conditions: the tool version is `code_execution_20260120` or later, programmatic tool calling is in use (code in the sandbox calling the request's other tools), and the container is reused.

**3. Does the answer change on Claude Haiku 4.5 with `code_execution_20260521`?**

Variables don't persist there either. Claude Haiku 4.5 accepts the newer tool types but lacks programmatic tool calling and REPL state persistence, so they behave like `code_execution_20250825`.

**4. The tool is in the request, the user asks for "good morning" in Portuguese, and no code runs. Is this a bug?**

It is expected. Claude evaluates whether execution would help, and it answers translations, simple arithmetic, simple unit conversions, well-known math facts and factual, conversational or creative requests directly.

**5. A response shows a code execution call with no result, next to a call to one of your client tools (tools your application runs). What do you send?**

Send the `tool_result` blocks for your client tools. The code execution result follows in a later response once those are received.